**System prompts as a place for inspection instructions**

The system prompt of a Claude agent can guide Claude to inspect its environment, that is, to observe and verify the results of its actions. A developer writes the desired checks into the prompt as instructions. For a video creation agent, these might tell Claude to generate timestamped caption files with whisper.cpp, to extract screenshots with FFmpeg, and to check file sizes and formats before uploading. Instructions of this kind help Claude catch errors early.